**Q: Should I hold Claude Code at the version I have when I start using it with Amazon Bedrock, or upgrade? And if I upgrade, how?**

Upgrade. With Claude in Amazon Bedrock, the AWS-managed service that offers Claude through the Messages API on the `bedrock-mantle` endpoint, the Claude Code version to run is the latest one. Getting there takes a single command in your terminal:

```bash
claude update
```

That command upgrades Claude Code itself. Run it before pairing Claude Code with Bedrock so that you aren't working from an older release.